**Can a search result citation point at a single sentence within a paragraph?**

It can't if the sentence shares a text block with the rest of the paragraph. Citations that `claude-sonnet-5` and other supported models produce for `search_result` blocks in the Claude Messages API locate text by block indexes into the result's `content` array, and a substring of a block isn't citable. The quoted passage in `cited_text` may therefore run longer than the portion the answer relied on. The rule behind this behavior is that the text block is the minimal citable unit.